# Email to the Cloud Team: Storage Work for Our EFS Offering

**Subject:** Working session to connect our bucket for Enterprise Frontier Safeguards

Hi all,

We are setting up our Claude Platform organization to offer Enterprise Frontier Safeguards (EFS) to customers, and step 3 of that setup, connecting a bucket, needs your help.

**Why we are doing this step.** Steps 3 and 4 (connecting the bucket, then creating the workspace that has EFS on) depend on who holds the encryption key and the storage bucket, so we settled that before starting. A company whose customers all hold their own key and bucket skips both steps. Not all of ours do, so both steps apply to us.

**What the bucket must do.** It has to be able to receive Transcripts and Safety Cases. Transcripts are readable copies of prompts and responses. If we lack a bucket like that, requests that carry a user profile ID produce no Safety Cases for us.

**How the session will run.** I will open the Data retention page in the Claude Console (platform.claude.com/data-controls/retention) and select **Organization** at the top. Under **Storage destinations**, we will follow **Connect storage** together. Part of the customer-owned storage setup happens in our cloud account, which is your side of the work. That part would exist even if we used the Admin API.

**About the key.** Customer-managed keys are optional, and we plan to use one. Access to them can take a day longer than EFS access. Until **Encryption keys** shows up on that same page with **Organization** selected, we won't register the key or create the workspace. The wait is the same for our key or a customer's. Should it still be absent after a day, I will ask our account team or contact support.

Thanks,
Mara